**I've set up per-directory CLAUDE.md files, deny rules and sparse worktrees in our monorepo. Is that all I need for Claude Code to handle changes that cut across packages?**

Not entirely. Those settings decide what Claude sees: per-directory CLAUDE.md files load the conventions for the code being touched, `Read` deny rules in `permissions.deny` block files such as build output, and `worktree.sparsePaths` limits which directories a worktree checks out. When one change spans several packages, the outcome also depends on how you scope the task and in what order the work happens. Two habits help in Claude Code: hand Claude the entire change in a single session, and have it plan in plan mode before it edits anything.